Rashid, a financial analyst, uses Claude Code to run spreadsheet scripts in its sandbox. His notes folder should stay untouched unless he agrees, and his finished reports may be read but not overwritten without his say.

In Claude Code v2.1.354 or later, `sandbox.filesystem.ask` lists paths that sandboxed commands can use only after approval. Rashid adds this to his user settings, `~/.claude/settings.json`:

```json
{
  "sandbox": {
    "filesystem": {
      "ask": [
        "~/Notes",
        { "path": "~/Reports", "access": "write", "yesLasts": "session" }
      ]
    }
  }
}
```

The plain string blocks sandboxed access to `~/Notes` until he allows that path. The object blocks only write access to `~/Reports`, again until he allows it, and `"yesLasts": "session"` removes the option to save that approval for later sessions. He allows each path separately.